**Q: How does my code actually get hold of an `IBOCreator` or `IBOAdmin` object in the Zoom Windows Meeting SDK?**

The SDK passes them to your `IMeetingBOControllerEvent` listener, with one callback for each breakout room role:

- `onHasCreatorRightsNotification(IBOCreator*)`
- `onHasAdminRightsNotification(IBOAdmin*)`
- `onHasAttendeeRightsNotification(IBOAttendee*)`
- `onHasDataHelperRightsNotification(IBOData*)`
- `onHasAssistantRightsNotification(IBOAssistant*)`

The example listener in the Zoom plugin, in Anthropic's `knowledge-work-plugins` repository, stores each interface pointer in a member variable when it is received and exposes it through an accessor method. For the Creator role, the two pieces look like this:

```cpp
void onHasCreatorRightsNotification(IBOCreator* pCreatorObj) override {
    std::cout << "[BO] Received CREATOR role" << std::endl;
    m_boCreator = pCreatorObj;
}

IBOCreator* GetCreator() { return m_boCreator; }
```

The remaining accessors are `GetAdmin()`, `GetAttendee()`, `GetData()` and `GetAssistant()`.